Staging and production for a ski-resort trail-report bot both still have file expiry set to zero, a leftover from a rollback that the team has since upgraded past. The bot runs on self-hosted Claude Managed Agents on Kubernetes. The zero disables idle cleanup, which deletes a session's `/workspace` files after a set idle time.

Once the release is newer than 0.17.x and the usual idle limit has passed since any restore, the team copies needed files, because sessions past the limit can lose them within minutes. Then it sets `dispatcher.retentionDays` to the recorded values in the running release's sandbox values files.

Editing the files isn't enough. From that release's archive, run the sandbox chart's upgrade once per environment, each with its own Helm release name, namespace, and values file:

```bash
helm upgrade cma kubernetes/chart --namespace cma -f cma-values.yaml --wait
```